**Timeout while creating a Claude Tag Bundle credential. Safe to retry?**

You can send it again. In the beta Claude Tag API, Create Bundle Credential can be repeated after a timeout or a 5xx error, and the repeated request returns 409 if the credential was already stored. Create Bundle Domain, which adds an allow or block entry to a Bundle, works the same way and returns 409 if the Bundle Domain was stored:

```
POST /v1/organizations/claude_tag/bundles/{bundle_id}/credentials
POST /v1/organizations/claude_tag/bundles/{bundle_id}/domains
```

Create Bundle differs. Sending that request again creates a second Bundle, so after a timeout or 5xx you wait briefly and list the Bundles before resending.